**The risky code paths are the ones plain turns skip**

Resuming a saved conversation, compacting it, switching models, introducing tools late, or changing instructions runs code that a simple exchange with `claude-opus-5-5` never touches. Those are the sessions to test when you want to know whether your Claude API integration invalidates thinking blocks. Before relying on the results, prove the test can detect a problem: in a session where Claude thinks, make a change on purpose through your own code and see it fail, then remove that change. What you're testing for is a failure of the prefix check, which rejects thinking whose preceding content was modified.